**Q: Why doesn't the Claude Managed Agents async tools tutorial loop just test for `end_turn`? Seems simpler than the inverted check.**

`end_turn` isn't the only stop reason that a `session.status_idle` event can name. The Python program singles out the one reason at which it must continue and exits on the rest:

```python
case "session.status_idle":
    # At requires_action, a call waits on you, so keep reading
    if event.stop_reason.type != "requires_action":
        print(f"Session idle: {event.stop_reason.type}")
        break
```

With `requires_action`, a call such as the background `deploy` is waiting on the client, so the turn isn't over and the program goes on reading the stream. Any other value gets printed as the last line, which means that line can name something besides `end_turn`. A test for `end_turn` alone would not leave the loop on those other reasons. Async tools belong to the Managed Agents beta (`managed-agents-2026-04-01`).